Users of Gabriel's legal research app stare at a spinner while Claude reasons through a hard question. His C# backend streams the response, and he fakes a progress indicator with a timer. He would prefer a real number, and he also wants control over how the reasoning is displayed.

Two additions to the Anthropic C# SDK apply. The thinking display setting became generally available in version 12.10.0 (2026-03-31). Version 12.23.0 (2026-05-21) added support for the `thinking-token-count` beta, which gives estimated tokens in thinking block deltas when streaming. A delta is one incremental piece of a streamed block. Gabriel upgrades to 12.23.0 or later, uses that beta, and drives his indicator from the estimated tokens. He labels the figure as approximate, since it is an estimate, and he relies on it only for streamed requests.